During a livestreamed demo of a home-brewing assistant, the developer's terminal briefly shows its environment variables on screen. One of them is `ANTHROPIC_ENVIRONMENT_KEY`. They wonder whether a fix can wait for the weekend redeploy, and whether cancelling the key would even affect a process already running.

That value is the environment service key of a self-hosted environment on Claude Managed Agents (beta). It authorizes polling the environment's work queue and submitting results back to sessions. Suspicion of a leak is enough reason to act: revoke the key and generate a replacement immediately.

Revocation is validated on every request, so it takes effect on the worker's next call. The developer's own worker needs the new key at that point too. The replacement goes into a secrets manager, not an environment file or a sandbox image. Waiting for an alert is no substitute, since Anthropic cannot know that a key was compromised.